`desktopHome`, `coworkTabEnabled`, and `chatAdvancedFileAnalysisEnabled` are examples of Claude Desktop keys that turn Chat, Cowork, Code, or Advanced file analysis on or off. A device profile for Claude for Government should leave keys of this kind unset. The app takes its direction on these products and features from Product availability, a setting on the Config page of the Claude for Government portal, and not from the profile.